Dozens of buttons and dropdowns have piled up in a hospital supply coordinator's sketch for an inventory lookup tool, and she cannot decide how to arrange them so that colleagues can find each one.

The data-explorer template in the Playground plugin for Claude Code offers an arrangement. A playground is a self-contained HTML file with controls, a live preview and a copyable prompt, and this template covers playgrounds about queries, APIs, pipelines and structured configuration. It sorts the controls panel into six groups, in this order:

1. Source/tables
2. Columns/fields
3. Filters
4. Grouping
5. Ordering
6. Limits

Following that scheme, she would put the choice of tables under source/tables, the choice of fields under columns/fields, and each condition under filters. Grouping, sort order and the cap on results take the last three groups. The whole panel sits on the left, with formatted output and prompt output on the right.